**If all our developers go through Claude apps gateway, does the gateway control which Claude Code version they run?**

It doesn't carry the updates. The Claude Code CLI's update checks are separate from gateway traffic, so routing developers through Claude apps gateway doesn't pin their version. To hold developers on a particular release, pin versions through your own distribution of Claude Code. To block the CLI's updates, set the `DISABLE_UPDATES` variable to `1`. The gateway's own version is a different matter: you pin it in your container image, and fixes in new Claude Code releases, including security fixes, reach the gateway only when you update that pin and redeploy.